Priya leads a small backend team and wants one tool that will look over her code for security holes, weak design choices and places where it falls short of regulatory standards. Browsing the Claude plugin marketplace on claude.com, she finds Opsera DevSecOps. DevSecOps refers to bringing security work into ordinary development and operations. The plugin's listing describes it as an AI-powered DevSecOps agent that analyzes a codebase for three kinds of problem: security vulnerabilities, architectural risks and compliance gaps. Those three match Priya's concerns closely. The listing groups the work into architecture analysis, security scanning, compliance auditing and SQL security, and it notes that a free trial is included.